A pull request often touches files under more than one rule in `.claude/approvals.yml`. Say one rule yields `claude: approves` with `seats: 1` and another yields `claude: comments` with `seats: 2`. Claude comments, because `comments` ranks above `approves` (and `blocks` would rank above both), and both seat requirements have to be satisfied, though the same person may count toward each. Expiry leans strict as well: the shortest `max_age` decides when results lapse. This is how Claude Approvals combines rules into one verdict, the strictest among those that apply to the changed files.